**Code review: a handler that rewrites `/memories` paths**

*A teammate's handler for the Claude memory tool swaps the `/memories` part of each path for a folder named after the user, then opens the result. Is that legitimate, and what should I flag?*

The swap is the intended design. In memory tool requests, `/memories` is a prefix that your handler translates into real storage. A per-user directory is one valid target, and keys in a database are another.

What to check is confinement. Every memory operation must stay within the `/memories` directory, and the handler must reject any path outside it. This guards against path traversal, where a path escapes the intended directory and reaches other files. Flag the change if the handler opens translated paths without enforcing that restriction on every command.